# Decision Guide: What to Redeploy After a Change to the Coding Agent Demo

A change to Anthropic's archived `riv2025-long-horizon-coding-agent-demo` reaches the running system in one of four ways, depending on which file was edited. The project, made for AWS re:Invent 2025 and no longer maintained, runs its agent from a Docker image and defines its AWS resources in a CDK (AWS Cloud Development Kit) stack.

**Did you edit agent code, prompts or the scaffold?** Files under `prompts/`, `claude_code.py`, `bedrock_entrypoint.py`, `src/*.py` and `frontend-scaffold-template/` all call for a Docker image rebuild and push. A CDK deploy is not needed. For prompts, the cause is the Dockerfile instruction `COPY prompts/ ./prompts/`, which places them inside the image at `/app/prompts/`. A merge to `main` by itself leaves the running agent on the old copies.

**Did you edit the stack definition?** An edit to `infrastructure/lib/claude-code-stack.ts` is the reverse case: deploy with CDK and leave the image alone.

**Did you edit environment variable defaults in the `Makefile`?** Skip both the rebuild and the CDK deploy, and apply the new values with:

```bash
make update-runtime-env
```

**Did you edit a file in `.github/workflows/`?** GitHub Actions picks the change up from `main`, so neither a rebuild nor a CDK deploy is involved.

One common fix falls into that last group. The deploy-preview workflow, which builds the generated app and deploys it to CloudFront, looks through workspace subdirectories for `dist/`. When the generated app writes its build output to a directory with another name, the find pattern in `.github/workflows/deploy-preview.yml` has to be updated to match.